**Q: Our agent on Claude Sonnet 4 has a bit of everything: computer use, the text editor, code execution, a couple of MCP servers. Which of these need work for Claude Sonnet 5.6?**

Potentially all of them. Two steps apply from any starting model. If you use an earlier version of the computer use tool, move to the computer use toolset. If the API rejects one of your MCP servers, rename that server.

Starting from Claude Sonnet 4 adds two more steps to your Messages API migration. Update the text editor and code execution tools, and handle the context window stop reason in the code that checks why a response ended. The Claude Sonnet 4 steps also cover earlier Sonnet models, such as Claude Sonnet 3.7.